**Q: I'm new to `BetaAutoResumeMiddleware` in the Anthropic Python SDK. What keeps it from resuming forever, and will I get an exception when it gives up?**

Two arguments control it, and you pass one or both. `max_resumes` is the most times the middleware will resume one turn that stopped early. `should_resume` is a function that decides each time whether to resume, and with an async client that function can be async.

```python
from anthropic import Anthropic, BetaAutoResumeMiddleware

client = Anthropic(middleware=[BetaAutoResumeMiddleware(max_resumes=3)])
```

Hitting the limit isn't an error: a turn that reaches it is returned as it is, so your code should be ready for an unfinished turn. A message thread (beta), created with `client.beta.messages.thread(...)` to keep the conversation on the server, resumes its turns within these same limits.